**I'm wiring up the Zoom virtual agent on iOS with the Zoom plugin's bridge example. I assume the native handlers get attached as soon as the script is injected?**

They are attached later than that. In the iOS JS bridge pattern from the partner-built Zoom plugin in Anthropic's knowledge-work-plugins repository, the Swift string `exitHandlerScript` first registers a listener for the `zoomCampaignSdk:ready` window event. When that event fires, the script checks that `window.zoomCampaignSdk` exists, and only then sets `window.zoomCampaignSdk.native` to an object with two members, `exitHandler` and `commonHandler`, each carrying a `handle` function:

```swift
let exitHandlerScript = """
window.addEventListener('zoomCampaignSdk:ready', () => {
  if (window.zoomCampaignSdk) {
    window.zoomCampaignSdk.native = {
      exitHandler: { handle: function() { window.webkit.messageHandlers.zoomLiveSDKMessageHandler.postMessage('close_web_vc'); } },
      commonHandler: { handle: function(e) { window.webkit.messageHandlers.commonMessageHandler.postMessage(JSON.stringify(e)); } }
    };
  }
});
"""
```